`List<MessageParam>` is the conversation history for the Claude Messages API in the Anthropic C# SDK, and it accepts `UserMessageParam`, `AssistantMessageParam` and `SystemMessageParam` entries. A follow-up turn that brings a new instruction appends three items: the assistant reply, the next user message, and then the system message. Below, `first` is the response to the earlier request.

```csharp
messages.Add(new AssistantMessageParam { Content = first.Content.Select(b => new ContentBlockParam(b.Json)).ToList() });
messages.Add(new UserMessageParam { Content = "Now review the calling code." });
messages.Add(new SystemMessageParam { Content = "From now on, include type annotations." });
```